Updating and deleting a Bundle credential return different things in the Claude Tag API, which is in beta and restricted to Claude Enterprise organizations. After an update, the caller gets the credential itself back; that request is `POST /credentials/{credential_id}`. After a deletion, the caller gets the deleted credential's ID in the field `bundle_credential_id`; that request is `DELETE /credentials/{credential_id}`. Each path is relative to the Bundle's URL, `https://api.anthropic.com/v1/organizations/claude_tag/bundles/{bundle_id}`.